Language choice matters for the serving side of a wrapped Model Context Protocol (MCP) server in a Claude Managed Agents (beta) self-hosted sandbox. The SDK worker has to reach the MCP server whose tools were declared as custom tools on the agent, connect once at startup, and keep that one session for its whole lifetime. Only the Go, Python, and TypeScript SDKs include the worker used for this step, which is named `EnvironmentWorker`.